In a text adventure game, the narrator's output should halt at one of two marker words, and the game engine reacts differently to each. The developer has been scanning finished text for the markers and trimming it by hand.

The Claude Messages API accepts custom strings in the `stop_sequences` request parameter. When Claude encounters one of them, generation ends and the response has `stop_reason: "stop_sequence"`. A separate response field, also named `stop_sequence`, tells which string fired, so the engine can branch on it. With the Python SDK:

```python
client = anthropic.Anthropic()
response = client.messages.create(
    model="claude-opus-5-6",
    max_tokens=1024,
    stop_sequences=["END", "STOP"],
    messages=[{"role": "user", "content": "Generate text until you say END"}],
)

if response.stop_reason == "stop_sequence":
    print(f"Stopped at sequence: {response.stop_sequence}")
```

The request parameter is plural, `stop_sequences`, while the response field is singular.